**VoyageAI setup requirements**

VoyageAI, the recommended embedding provider for RAG (retrieval-augmented generation) pipelines in the Claude Academy course "Building with the Claude API", needs three things before it can generate embeddings:

- Sign up for a separate VoyageAI account.
- Get a VoyageAI API key, which is free to get started.
- Add that key to your environment variables.

The separate provider is needed because Anthropic doesn't currently provide embedding generation.